Suppose one of a support lead's channels cannot be read on Tuesday morning. Fatima's worry is twofold: Monday's escalations might never reach her, and she might not even learn that something was missed.

The Daily brief quickstart in anthropics/claude-quickstarts, an agent that summarizes Slack channels and GitHub pull requests each weekday, addresses both through bookmarks. A bookmark, stored in `bookmarks.json`, marks where each source was last read. The agent's instructions in `agents/daily-brief/agent.md` tell it to read each source from ten minutes before that source's bookmark. A source that fails keeps its bookmark, so a later run starts from the same place. The failed source is also named in the brief as unreadable. Under those steps, Fatima's Tuesday brief names the channel that could not be read, and the next successful read begins ten minutes before the old bookmark.